Noor's pull requests keep failing CI for formatting alone. Claude Code edits a file, she forgets to run the formatter, and the pipeline turns red. A sticky note on her monitor reading "format before push" has not helped.

A `PostToolUse` hook removes the need to remember. Hooks in Claude Code deterministically run logic at points in the agent lifecycle, and a common use of this event is auto-formatting code after Write or Edit to prevent CI failures. The hook looks like this:

```
"PostToolUse": [
  {
    "matcher": "Write|Edit",
    "hooks": [{ "type": "command", "command": "bun run format || true" }]
  }
]
```

The `matcher` value `Write|Edit` ties the hook to those two tools. The inner entry has the type `command` and runs `bun run format || true`. Noor can also ask Claude to add the hook for her.